# Shell loop, `connect` or SDK: choosing how to follow a Managed Agents session

Three tools can follow the events of a Managed Agents session, and they suit different jobs.

**Use an `ant` shell loop for exploration and demos.** The loop opens `ant beta:sessions:events stream` first, sends a message second, and then reads events one line at a time. Its logic is a small dispatch on the event type, `case $(jq -r .type <<<"$event")`. For `agent.message` it prints the text with `jq -r '.text // empty'`, where `text` is a field that the stream's `--transform` extracts. On `session.status_idle` or `session.status_terminated` it breaks. That is adequate for sending a prompt and watching the answer.

**Use `ant beta:sessions connect` when a person has to step in.** The shell loop treats every idle alike. It stops at the first `session.status_idle` even when `stop_reason.type` is `requires_action`, meaning that the session is waiting for input, for instance approval of a tool call. Running `ant beta:sessions connect <session-id>` attaches your terminal to that session so that you can allow or deny the call. Apart from its `--web` mode, this command needs an interactive terminal.

**Use the SDK for application code.** Any one of these requirements points away from the shell loop:

| Requirement | Tool |
|---|---|
| React to `agent.tool_use` or `agent.custom_tool_use` events | SDK |
| Reconnect after the stream drops | SDK |
| Remove duplicates by comparing against `events.list` | SDK |

This matches the wider division of labor: `ant` handles fairly static resources such as agents and environments, while applications drive sessions through SDK calls such as `sessions.create()`, `events.stream()` and `events.send()`.